Productive's connector for Claude operates on live data, its marketplace listing states. Claude works with the current contents of the user's workspace in Productive, an agency management platform, and the listing adds that Claude "respects the same permissions you have in the app." The user's permissions inside the Productive app therefore also apply in chat.